**What value goes in the `audience` field of a Claude federation rule for Google Cloud? My own service's URL?**

Use exactly the value your workload passes as `audience` when it requests its identity token from the Google metadata server, for example `https://api.anthropic.com`. That string ends up in the token's `aud` claim. When the Anthropic Workload Identity Federation rule pins the same value, it rejects Google tokens that were issued for other consumers, so those can't be exchanged for a Claude API access token.

Request side, using the gcloud CLI:

```bash
gcloud auth print-identity-token \
  --audiences="https://api.anthropic.com" \
  --include-email
```

Rule side, inside the `match` block:

```json
"audience": "https://api.anthropic.com"
```

Decode a token from inside the workload to confirm that `aud` equals the rule's value.